**Why can't my Admin API call include a workspace from another Region when I configure span export on Claude Platform on AWS?**

That's a limit of the platform. On Claude Platform on AWS, an Admin API request for a telemetry destination (the OTLP endpoint that receives OpenTelemetry spans) can include only workspaces that belong to your AWS account and are in the Region the request goes to.

The Region is part of the host name:

```
https://aws-external-anthropic.{region}.api.aws
```

Send destination requests there and sign them with your AWS credentials. Who may manage destinations is decided by your IAM policy, so check that policy when a teammate needs to add or change one.